Bedrock and Vertex AI customers have two choices of home for their user profiles, while Microsoft Foundry customers have one. A user profile represents an end customer, and since these three platforms lack the endpoints that create profiles, another organization has to hold them. The choice common to all three is a Claude API organization, and it is the one used for Foundry. The second choice, offered for Amazon Bedrock and Vertex AI traffic, is an organization on Claude Platform on AWS.